**The front of the prompt: why `tools` and `system` are costly to edit in the Claude Messages API**

Prompt caching lets a request reuse an already processed prefix. The API hashes that prefix in a fixed sequence: `tools` first, `system` second, `messages` last. To get a hit, everything up to the cache breakpoint must equal a recent request byte for byte.

The sequence explains which edits are expensive. The top-level `system` field is close to the beginning, so adding a single sentence to it yields a new hash. The system prompt misses the cache, and so does every cached message behind it. The `tools` array comes earlier still, and editing it invalidates the cache for the whole conversation.

Tools from an MCP connector server can arrive late without that edit. In this beta, which needs the `inline-tools-2026-09-15` header plus a single `mcp-client` header (`mcp-client-2026-09-15` or `mcp-client-2026-11-21`, whichever your platform accepts), the connection details go in `mcp_servers` as usual. A system message appended to `messages` then offers the server's tools:

```json
{
  "role": "system",
  "content": [
    {
      "type": "tool_addition",
      "tool": {
        "type": "tool_definition",
        "definition": { "type": "mcp_toolset", "mcp_server_name": "calendar" }
      }
    }
  ]
}
```

The `definition` here is the same `mcp_toolset` object that could sit in `tools`, so `default_config` and `configs` are available in this position too. It identifies the server by name only. The URL and the token belong to `mcp_servers` and never appear in a `tool_addition` block.

Adding the server by system message doesn't change its data handling: requests that use the MCP connector remain under the connector's data retention terms.